**Where streamed text sits in a Claude API event**

Code that reads a streamed Claude API response and looks for `text` at the top of a text delta event is looking one level too high. The text and its `type` are nested, so they are reached as `delta.text` and `delta.type`. In the recorded evaluation of Anthropic's Claude Cookbook RAG guide from July 2, 2024, the Claude 3.5 Sonnet judge rejected an answer that named `type` and `text` as the required pair. The reference answer gave the event's two required fields as `index` and `delta`.